An agent whose tool calls are checked by the server, with no person reviewing each one, needs boundaries around it. On Claude Managed Agents (beta), restrict its networking to limited access, hand it a key that has only narrow permissions, set a budget, and create an alert that fires on idle sessions. These four controls are the recommended companions to the `auto` permission policy, which evaluates each call and can allow it, deny it or hold it for approval.